**Base plus additive roles in Claude Enterprise**

"Base plus additive roles" is the recommended role structure for most Claude Enterprise organizations. An admin creates a "Standard Access" custom role with common features such as web search, memory, and projects, and assigns it to all members through an "All Users" group. Additive roles then grant specific capabilities, for example a "Cowork Enabled" role that only adds Cowork. Members who need the extra features join additional groups that layer them on.